Prompt refinement is a step of iterative improvement in the Claude Cookbook guide "Summarization with Claude" (August 7, 2024). It means revising a prompt to address a specific issue, such as making Claude's summaries more concise or more complete. Multi-shot prompting, in which the prompt includes several examples, was a really good first attempt in the guide, which recommends incorporating it alongside the advanced summarization techniques to raise performance further.